**Q: Beyond `type` and `mcp_server_name`, what else may go in an `mcp_toolset`?**

Four more fields, all optional. An `mcp_toolset` is the object in the Messages API `tools` array that configures a server's tools for Claude's MCP connector (beta).

- `default_config` is an object whose settings apply to every tool in the set.
- `configs` is an object keyed by tool name, and each value overrides the defaults for that tool.
- `cache_control` is an object that sets a prompt caching breakpoint for the toolset.
- `tools` is an array holding a pinned copy of the server's tool list.

Watch the beta header for the last one. Pinned lists need `mcp-client-2026-09-15` or `mcp-client-2026-11-21`, and `mcp-client-2025-11-20` doesn't support them. Send one MCP beta header that your platform accepts.